**Questions from people bringing earlier work into Cowork projects**

*Why make a Cowork project at all?*
It suits a recurring area of work. The project collects local folders to read and write, standing instructions, useful links and a dedicated memory store, so Claude is already set up with that context when a session starts inside it.

*I have a project on claude.ai. Can I use it in Cowork?*
Yes. Open **Projects** in the left navigation, choose **+**, and select **Import a project**. The other two starting points are **Start from scratch**, which creates an empty project with a new folder, and **Use an existing folder**. After choosing, you name and briefly describe the project, attach folders and write instructions. You can also attach projects from Chat, more folders or links later from the project's settings.

*What happens when an imported project has the name of one I already have?*
You can choose **Merge into existing**, which moves the imported sessions into your project. Any description that came with the import goes below your own. If the project is a ready-made one from your organization, it keeps its own description.

*Will my Cowork project be in the cloud, or visible to a teammate?*
No. Cowork projects live on your computer. They aren't synced to the cloud or shared with other people.

*Can Claude take me back to an old conversation?*
It can if your organization deploys Claude Desktop with its own model provider. In a chat or task on your computer, ask for a link to a chat that Claude found, then select the link to open that chat.